Midway through assessing a hiring tool, an AI governance counsel finds that it may fall under legal duties her company has never tracked. She wonders where those duties go once the assessment is finished.

In the ai-governance-legal plugin from Anthropic's claude-for-legal repository, the aia-generation skill drafts the AI impact assessment, and a different skill follows up on such findings. If new regulatory obligations emerged during the assessment, aia-generation hands off to reg-gap-analysis, and that skill tracks the gap. The plugin describes this kind of work as regulation-to-policy gap analysis.

The skill gives two examples of what prompts the handoff: EU AI Act high-risk status and a new sector rule. The handoff is conditional, so it applies only when the assessment has surfaced obligations that are new.